A forum post catches the eye of a developer who builds a screenwriting feedback tool on the Claude API. It reports that in one of Anthropic's own products, a certain settings change mid-conversation kept the earlier text reusable at no extra cost. She considers making the same change in her app.

The report concerns Claude's prompt cache, which reuses a repeated prompt prefix, and it can't be taken as evidence for her case. Reports from first-party product surfaces about keeping the cache do not transfer to API customers, because the serving path differs.

The way to check is an API-side probe. She sends requests through the API herself, continues some conversations with the change and some without it, and compares `cache_read_input_tokens` in the responses. The test matters because caching mostly fails through silent invalidation, so a wrong assumption would surface as unexplained cost.